The head of e-commerce at an apparel brand wants the website to look different for a first-time browser than for a loyal buyer, without anything on screen breaking the brand's rules. Netomi's ADX Studio is built for that goal. ADX stands for Agentic Digital Experience, and ADX Studio enables a brand's whole site to adapt to each customer as they browse while staying inside the brand's policies. Puneet Mehta, Founder and CEO of Netomi, calls ADX a new category. He describes the division of labor this way: "With ADX Studio, the enterprise sets the direction, and the experience takes shape around each customer as they explore." In his view, most websites are still built around pages and journeys that someone decided long before the customer arrived.